The `onboarded` flag returned by HubSpot's `get_user_details` tool is, according to the `smb-onboard` skill's checklist in Anthropic's Small Business plugin, only a hint about HubSpot's guided setup. It is not the test of whether a portal is ready for `lead-triage`, the recipe that ranks open leads. The checklist's reason is that a portal with hundreds of contacts can still report `onboarded: false`. Readiness is judged by the contact count instead.